**What a successful Plugin upload sends back**

HTTP 200 and a JSON body whose `type` is `"plugin_version"` signal that a Claude Enterprise organization's upload of new Plugin files succeeded. The body identifies the version (`id`) and its Plugin (`plugin_id`), records origin (`created_at`, `created_by`), lists contents and scan results (`components`, `content_scan`), carries manifest data (`description`, `display_name`, `manifest_version`), and adds `reach` and `release_notes`. In the Claude API this response is the PluginVersion object, returned by the Create Plugin Version endpoint of the Plugins API. Claude Console organizations and those with HIPAA readiness enabled cannot call that API.